**I'm building a dashboard for agents running on Claude Managed Agents. What should drive the live progress view? I heard about a "display updates" switch.**

Build the view on session events, which are how you follow an agent's progress in Claude Managed Agents. The switch you heard about is `thinking.display: "updates"`, a beta setting that fills in progress updates, the short notes that Claude writes between tool calls. It exists only on the Messages API, where it needs the `thinking-display-updates-2026-08-18` beta.

The reason is structural: `display` lives inside the `thinking` field, and an agent in Managed Agents has no `thinking` field. With no such field, there is no display setting to change.